**How far along is Rowan, Rocket Money's texting agent? Can anyone sign up for it?**

At the time of Anthropic's Rocket Money case study, it was not open to everyone. Rowan is Rocket Money's personal finance agent, built on Claude, which users reach by text message and ask questions in plain language. The case study describes it as beginning a phased private rollout after its beta. The first group to get it was its first paying users, and the plan was to expand access through the second half of the year. So Rowan had moved past beta testing into paid use, but access was being widened in stages and the launch was private.